**Q: I want to sync our directory groups into Claude Enterprise and set spend limits from code. Last I checked, that meant raw HTTP and an `sk-ant-admin` key. Still true?**

Neither part is current. SDK releases now expose these endpoints under `client.beta.organization`, with accessors such as `.rbac_groups`, `.rbac_roles`, `.spend_limits` and `.analytics`. The credential is a scoped key that the primary owner creates in claude.ai with the matching scopes: custom-role reads use `read:members`, and usage and cost analytics (beta) uses `read:analytics`.

A Claude Enterprise (claude.ai) organization can call members, invites, and usage and cost analytics. It also gets Enterprise endpoints: groups and group members (read and write), custom roles (reads), spend limits, and the Claude Enterprise Analytics API. Your group sync and spend limits both fit.